Web fetch is supported in Claude Managed Agents sessions that use async tools. Managed Agents is in beta, under the `managed-agents-2026-04-01` beta header. The support comes with one rule about URLs in results: a URL contained in a custom tool's result might not count as a URL that appeared in the session. A developer whose custom tool returns links shouldn't assume that web fetch treats those links as having appeared in the session.